**Troubleshooting: an internal gateway breaks browser tool requests**

*Situation.* Requests with the browser use tool (`browser_toolset_20260801`) succeed when sent straight to the Claude API and return `invalid_request_error` when routed through a company gateway that normalizes traffic. The error is raised before Claude runs, so the cause is in what the gateway sent. Compare the request before and after it, looking for these rewrites.

**Decorated tool entries.** A gateway that gives every tool a `name`, sets `strict: true`, attaches `input_examples`, adds `defer_loading` at entry level, or puts a code execution caller in `allowed_callers` corrupts this entry. It is a client toolset (an Anthropic-defined group of member tools that your application runs) and accepts none of those.

**Blanket headers.** The `fine-grained-tool-streaming-2025-05-14` beta header can't accompany the toolset. Exempt these requests.

**Merged tool lists.** If the gateway appends shared tools, check for one named `browser` or a duplicate browser toolset entry. Either is rejected.

**Normalized results.** A `tool_result` for a member call needs exactly `"toolset_name": "browser"`. A filter that strips unfamiliar fields removes it, and a case change alters it. The opposite rewrite fails as well: stamping `toolset_name` on all results makes those of non-member calls invalid.

**Model remapping.** An alias that swaps a supported model such as `claude-sonnet-5` for one without support for the toolset yields the same error.

Inspect the full message history, not only the last turn. Every member `tool_use` and `tool_result` block in the conversation is validated.